**`items.sources.enabled.slack_workspace`**

`items.sources.enabled.slack_workspace` is the workspace settings level within the record of where `enabled` comes from, in the `anthropic_beta_claude_tag_slack_workspaces` data source of the Anthropic Terraform provider (public beta). It holds the read-only String `slack_workspace_id`, the workspace's identifier, which starts with `slws_`. That is not Slack's own identifier. Slack's identifier lives in `items.slack.workspace_id` and starts with `T`.

```
items.sources.enabled.slack_workspace.slack_workspace_id   # starts with slws_
items.slack.workspace_id                                   # starts with T
```